**Q: I settled on my current research topic in under a week and I've been at it for ages since. A labmate said the scientific-problem-selection skill in Anthropic's Bio-Research plugin treats that pattern as a real problem. Is she right?**

A: She is. The skill calls it the "Time Paradox": scientists typically spend days choosing a problem and then years solving it. In the skill's view, that imbalance limits the impact of the work. Its nine component skills, which cover steps such as idea generation, risk assessment and defining success metrics, are meant to help scientists invest more time in choosing wisely.